**Q: Which library for filling PDF forms without wrecking their structure? I was leaning toward pdf-lib, if that's a sound pick.**

It is a sound pick by the account of the pdf skill's reference in Anthropic's anthropics/skills repository, which states that "pdf-lib maintains form structure better than most alternatives." That wording compares it with most other options, not all of them. pdf-lib is an MIT-licensed JavaScript library for creating and modifying PDF documents in any JavaScript environment. The reference's form-filling tips add a second recommendation: pre-validate the form fields before processing, so that checking comes ahead of the filling step.